**Avoiding permanent loss of local Cowork tasks**

Permanent deletion of inactive Cowork (local mode) tasks can begin on a member's computer once that member receives access to Claude Code under the HIPAA configuration, a Claude Enterprise setting. Tasks idle beyond `cleanupPeriodDays`, 30 days by default, are the ones at risk. Each task folder holds the task's transcript, uploaded files, and outputs, so members should be asked to copy out what they need before access is given. The warning also covers a seat change from **Chat** to **Chat + Claude Code**.